Can a grant be limited to a single workspace? With Claude Models on Google Cloud (Anthropic managed), an identity and access management (IAM) role is given on the Google Cloud project and therefore covers every workspace inside it. With Claude Platform on AWS, access can be allowed or denied one workspace at a time, although Claude Console sessions are organization-wide and IAM checks are bypassed by some Console pages. The per-workspace mechanism on AWS is an IAM policy that names the workspace's Amazon Resource Name (ARN).